No key has to be pasted anywhere for an Anthropic SDK program to find Claude API credentials, provided you have done the browser sign-in from your terminal and `ANTHROPIC_API_KEY` is not set. The SDK and the `ant` command-line tool then use the signed-in credentials automatically. The first time through, the browser asks for an organization (only if you are a member of more than one) and after that a workspace. The whole flow starts from a single command, `ant auth login`.